**Decision guide: does a message thread fit this Claude API workload?**

A message thread (the `thread` field on a Claude API request) lets follow-up calls in a conversation upload only their new messages. Five questions settle whether it is worth testing for latency.

**Are there many calls over one append-only history?** A thread needs a single growing conversation. It cannot help a one-call task, a wait that falls on the task's first call, or code that reconstructs history.

**Is there weight to leave out, and are the gaps short enough?** Good candidates have a long accumulated prompt, large payloads or a slow uplink. The pauses between calls, including tool time and user think time, must fit within a thread's lifetime. With short prompts, expect a result of "can't tell".

**Does any setting change mid-conversation?** A thread holds part of the request fixed. A model router, a top-level change of effort or thinking, and an edit to `system` or `tools` all clash with it. Check each latency technique in play against the Message Threads documentation's field rules and unsupported features.

**Is any call sent twice?** Hedged requests and client retries both duplicate a call, and both clash with a thread.

**Does the workload need a technique that the thread excludes?** Context editing (clearing older content on the server) and compaction (summarizing history) serve the same long conversations that threads do. Where the thread rules out something the workload depends on, measure the two as alternatives. If the Message Threads documentation offers a substitute for the excluded technique, that substitute changes what the model reads, so check recall on the evaluation set again.